Roughly a 4x speed increase, spread over perhaps 2x more contributors, is how Brex Head of Data & Analytics Sumeet Marwaha characterized a change in his company's data work in October 2025. Jobs that used to need specialist knowledge, such as adding a data table with every required file edit and test configuration, became something any engineer could do. In Anthropic's article on Claude Code at Brex, this multiplier effect is credited to the AI data engineering agent that Marwaha's Data & Analytics team built.